Claude Fable 5.1 is a legacy Claude model, called on the Claude API with the model ID `claude-fable-5-1`. Anthropic released it on September 1, 2026. The legacy label does not mean that it has been withdrawn: developers can still use it. The current model in the Fable line, however, is Claude Fable 5.2, and Anthropic's advice to teams on Claude Fable 5.1 is to consider migrating to that newer model.